**Settings and instructions in one reviewable file**

A meeting-notes app keeps its Claude agent's settings in a JSON blob, with the instructions squeezed into an escaped string. Prompt edits are painful to read in pull requests.

For Claude Managed Agents, the `ant apply` command of Anthropic's `ant` CLI (2.18.0 or later) syncs repo files to the platform, and it defines an agent as a Markdown file. The YAML frontmatter is the agent config, and the Markdown body is the system prompt.

```markdown
---
# agents/summarizer.md
name: Summarizer
model: claude-sonnet-5-6
tools:
  - type: agent_toolset_20260401
    default_config: {permission_policy: {type: auto}}
    configs:
      - {name: web_fetch, enabled: false}
      - {name: web_search, enabled: false}
---

You are a helpful assistant that writes concise summaries.
```

Here `name`, `model` and `tools` sit between the `---` lines, and the `configs` entries disable `web_fetch` and `web_search`. Running `ant apply agents/summarizer.md` prints the plan and asks before applying it.